**Token limit trips while a tool is still running. Compact right then? Claude Mythos 5.1, Claude API.**

No, wait until the tool round finishes. A tool round is open when an assistant turn contains a `tool_use` block whose `tool_result` has not been sent back yet. That assistant turn has to return to the API with its thinking intact, so never compact in the middle of the round. Mythos 5.1 has preserved thinking, which ties each thinking block to the conversation that produced it. In your loop, treat the size trigger as a request to compact later: send the pending assistant turn unchanged along with its `tool_result`, and run compaction once no `tool_use` is still waiting on a result.